**Guarding against an ambiguous empty binary list**

Two NVIDIA OpenShell tools disagree about a network rule naming no binaries: `openshell policy update` describes it as "any binary", whereas the prover treats it as covering no program and so passes it under every ceiling. A live OpenShell 0.1.2 sandbox sided with the prover and matched nothing, denying both curl and a copy of it. Since this outcome depends on `require_binary_identity`, claude-quickstarts' openshell-policy reference does not rely on it. Unless the boundary policy contains the rule as well, the answer is `unsupported`, given by `Enforced`.